**Every time I open a new chat in Claude I paste in our handbook and explain our rules again. There has to be a better way, right?**

There is: create a project. A Claude project keeps the files and instructions you reuse in one place, and each chat you start inside that project uses them. You add the handbook and write your rules once as the project's instructions, then begin new HR chats in that project.

An employee handbook project might hold the handbook, its leave addenda, an onboarding plan template, and a hiring manager's notes. HR teams can also make a project for onboarding, for a review cycle, or for benefits enrollment.